"How I built a legal platform for 280 million people at the Claude Code Hackathon" is the title of a session at Code w/ Claude 2026 Tokyo. Ilham Firdausi Putra of Pasal.id gave the talk, which the agenda placed on the Builder stage in the afternoon, from 14:00 to 14:30 Japan Standard Time (JST).